**Q: Is `version` on a Managed Agents agent zero-indexed? Is it a date string like the API version? And how do I tell when the agent was updated?**

It is neither zero-indexed nor a date. The `version` field of a Claude Managed Agents agent object is the agent's current version, an int32 number. It starts at 1 and increments when the agent is modified, so a freshly created agent reports version 1, and a higher number shows that it has been changed.

For timing, read `updated_at`, a string timestamp in RFC 3339 format, the same format as `created_at` (for example `2026-03-15T10:00:00Z`). Both `version` and `updated_at` are top-level fields of the object that Create Agent returns (`POST /v1/agents`, a beta endpoint requiring the header `anthropic-beta: managed-agents-2026-04-01`).